Staff at a car dealership group share front-desk computers, and Colm, the IT administrator, keeps finding Claude still signed in from an earlier shift. His workaround is a sticky note on each monitor reminding people to log out. Claude Enterprise has a better fit in its session security settings, which belong to its identity and access management controls.

These settings let administrators configure session timeout, re-authentication and session management policies. Session timeout addresses how long a signed-in session lasts, and re-authentication addresses having users sign in again. They serve a different purpose from IP allowlisting, which restricts Claude to approved IP ranges and is about where access comes from. Colm's problem concerns sessions that linger, so he configures timeout and re-authentication policies in Claude Enterprise instead of relying on each employee's memory.